**If I push our GHES marketplace through `extraKnownMarketplaces`, do developers still need their own git access?**

Yes. The managed setting `extraKnownMarketplaces` registers the plugin marketplace entry, but Claude Code still clones the repository with each machine's existing git credentials. The Claude Code CLI and desktop clone the same way. On all of these surfaces, every user needs git access to the GitHub Enterprise Server (GHES) host from their machine.

```json
{
  "extraKnownMarketplaces": {
    "internal-tools": {
      "source": {
        "source": "git",
        "url": "https://github.example.com/platform/claude-plugins.git"
      }
    }
  }
}
```

With this setting, a machine lacking credentials fails the clone without prompting, and the `/plugin` **Errors** tab shows why. GHES support is for Team and Enterprise plans.